A freelance developer named Adaeze has just finished a booking site for a dental practice. The practice has a Checkly account with no monitoring configured yet, and she prefers to do this kind of work from the terminal with an AI coding agent beside her. She needs help that reaches from the first setup through to later upkeep.

The Checkly plugin in the Claude marketplace contains a skill for this job, named `checkly`. Its description reads: "Set up, create, test and manage monitoring checks using the Checkly CLI." The CLI is Checkly's command-line tool, so the skill fits the way she works. The four verbs also cover her whole task: initial setup, creating checks, testing them and managing them over time. Adaeze finds the plugin at claude.com/marketplace/plugins/checkly and selects "Add to Claude".